A subtitle-timing tool runs agent jobs with many steps, and its roadmap has two unglamorous entries: reuse the repeated parts of prompts, and keep long conversations from ballooning. The developer has estimated a sprint for each and would rather spend the time on the editor interface.

If the jobs run on Claude Managed Agents, those entries are covered by the harness, the pre-built layer that runs the agent loop and executes tools on managed infrastructure. It supports built-in prompt caching, compaction and other performance optimizations aimed at efficient, high-quality agent outputs.

The product is in beta, with the header `managed-agents-2026-04-01`. The alternative path, building a custom agent loop with direct model access, is the Messages API, which suits a developer who wants fine-grained control.